**The advisor strategy**

An orchestration pattern is a way of dividing a job among several models. The advisor strategy is one such pattern, and it separates direction from execution. A smaller, cheaper model does the work, while Claude Fable 5 sets the strategy. According to Anthropic, the arrangement often matches frontier-level results at a fraction of the token cost. The claim says "often," so it describes a frequent result and does not promise that result on every task.

The pattern draws on a model range with distinct roles. Anthropic's on-demand webinar "Building on the Claude Platform: Claude Fable 5 and model orchestration patterns" described the Claude lineup as wider than it had ever been. It placed Fable 5 at frontier reasoning and long-horizon agentic work, and Opus 4.8 at everyday complex tasks. Sonnet 5 was called the workhorse default, and Haiku was the model for speed and scale.

The webinar pairs the advisor strategy with an orchestrator strategy and describes the two together through a single division of labor: Fable or Opus plans and delegates, while Sonnet and Haiku execute. The planning seat in that description is therefore open to two model families, as is the execution seat. Among the stated learning goals is knowing when this split should be applied.

That question of timing is central to the session as a whole. Anthropic presents the webinar as a framework with which developers can think through how to put Fable in the advisor role and when to hand work off to other models.